The CLAUDE.md of the "Ship Your First Managed Agent" workshop includes a vocabulary rule for Claude Code: when explaining things to the participant, it uses the Claude Managed Agents platform's exact names. The list is agents, environments, sessions, events, skills, custom tools, multiagent, threads, memory stores and session outputs. The participant is there to learn Claude Managed Agents.